`rbac_group_id` and `user_id` are the two path parameters of the Claude API's Remove RBAC Group Member endpoint, and both are strings. The first holds the ID of the RBAC Group, and the second holds the ID of the User being removed from it. They fill the placeholders in this path:

```
DELETE /v1/organizations/rbac_groups/{rbac_group_id}/members/{user_id}
```

Only Claude Enterprise organizations can call the endpoint, and a group with source type `"scim"` (provisioned by an identity provider) cannot have its membership changed this way.